Work already done in chat can be made reusable in two ways for people using the classic side panel of Claude in Chrome (paid plans, Chrome browser). If one well-crafted prompt did the job, hovering over that sent message shows an icon for saving it as a shortcut. If the workflow took several messages to complete, the whole conversation becomes a repeatable shortcut through "Convert to task", found in the conversation header.